# Worked example: reading a Get Plugin response

An administrator in a Claude Enterprise organization (the only kind with access to the Claude Plugins API, and not if HIPAA readiness is enabled) calls `GET /v1/organizations/plugins/{plugin_id}`. Part of Anthropic's example 200 body follows:

```json
{
  "id": "plugin_01JyHfbRkZvD1gW7oTqXc3Ne",
  "name": "code-review-helper",
  "display_name": "Code Review Helper",
  "components": [
    {"description": "description", "name": "review-pr", "type": "skill"}
  ],
  "content_scan": {
    "assessment": "warn",
    "reason": "credential_exposure",
    "status": "completed"
  },
  "latest_version_id": "pluginver_01KaZmQpRsTuVwXyZ2b4c6d8",
  "served_version_id": "pluginver_01K9wPcHd4Rm2Tx8Vq6Ln3Sb",
  "served_version_pinned": true,
  "organization_installation_preference": "auto_install",
  "organization_installation_preference_inherited": true,
  "reach": "contained"
}
```

*Which Plugin is it?* The `name` is `code-review-helper`, shown with the `display_name` Code Review Helper. The full body adds `type` (`"plugin"`), `description`, `manifest_version`, a `marketplace_`-prefixed `marketplace_id`, `owner`, `created_at`, `updated_at`, and `created_by` with its `email_address`, `type` and `user_id`.

*What does it contain?* The `components` array has one entry, a `skill` named `review-pr`. Each entry has a `name`, a `description` and a `type`.

*Which versions are recorded?* There are two `pluginver_` IDs, and here they do not match: the served version is not the latest one. The boolean `served_version_pinned` is `true`.

*What did the scan report?* Within `content_scan`, the `status` is `completed`, the `assessment` is `warn`, and the `reason` is `credential_exposure`.

*What about installation?* The `organization_installation_preference` is `auto_install`, its companion boolean `organization_installation_preference_inherited` is `true`, and `reach` is `contained`.